**The error names a program, but a folder is what's missing**

Dmitri, a DevOps engineer, deleted a scratch checkout on his build machine. Sessions he started from his browser then failed with `Session failed: spawn error:` and an `ENOENT` message naming a program file, so he prepared to reinstall.

The machine runs `claude remote-control`, the Claude Code Remote Control server that makes local sessions reachable from claude.ai/code and the Claude mobile app, on a version older than v2.1.318. Before v2.1.318, a session whose working folder was missing failed with exactly that text, naming a program file instead of the folder. Later versions report `Session failed: working folder not found:` followed by the quoted path.

Dmitri should check whether the folder still exists. If the server is running, he can restore the folder and start the session again, or stop the server. If it has exited, he runs `claude remote-control` from an existing folder.